**Q: Can MCP tool approvals for scheduled tasks expire in Claude Desktop on 3P? And does zero revoke everything?**

They can expire. The managed key `mcpScheduledTaskApprovalLifetimeDays` ("Scheduled-task tool approval lifetime", since 2.7032.0) takes an integer from 0 to 3,650: the number of days a scheduled task reuses a persistent MCP tool approval before asking again. A value of `0` is off. Left unset, there is no limit, except for folder deletes, which get 30 days.

Zero does not revoke everything. In Code, any allow rule in a user's or a project's Claude Code settings keeps allowing the tool, even at `0`, until someone removes the rule. Earlier approvals were usually saved as such rules.